# Foreground and background subagents in Claude Code

A subagent in Claude Code is a specialized assistant that handles a side task in its own context window and hands a summary back to the main conversation. Each one runs in one of two modes.

In the foreground, the subagent holds up the main conversation until it is done, and any permission prompts it triggers are passed through to you as they arise. In the background, it works concurrently, so you can keep typing and working while it runs.

Background is the usual case. With nothing configured, every subagent that Claude spawns from your main conversation starts in the background, with the single exception of the `web-fetch` subagent. Skills that declare `context: fork` sit outside this rule: Claude Code applies its separate rules for running skills in a subagent to them, and it does so whether fork mode is on or off.

The two modes differ in what the subagent can use. A background subagent gets a smaller set of built-in tools than a foreground one. Two kinds of subagent are exempt from that reduction: conversation forks, and foreground subagents that have been resumed.

They also differ in how the result arrives. The output of a background subagent reaches Claude as a completion notification in a later turn. Claude holds off on reporting the findings until that notification comes in. If you ask how the work is going before then, the answer is that the subagent is still running.